**Messaging Between a Host Page and Zoom Phone Smart Embed**

Zoom Phone Smart Embed runs inside an iframe on a host web page, and its event and control flow is based on `window.postMessage`, the browser mechanism for passing messages between windows. The partner-built Zoom plugin in the anthropics/knowledge-work-plugins repository covers this in an example in its phone skill, titled the Smart Embed postMessage Bridge Pattern. According to that example, reliability depends on two things: strict initialization order and origin validation.

An origin identifies the site that a message comes from or is addressed to. The example stores the Zoom origin in one constant and looks up the embedded phone iframe by its element ID:

```javascript
const ZOOM_ORIGIN = 'https://applications.zoom.us';
const iframe = document.querySelector('#zoom-embeddable-phone-iframe');
```

The constant is used in both directions. Commands going out are sent with `iframe?.contentWindow?.postMessage(message, ZOOM_ORIGIN)`, so `https://applications.zoom.us` is named as the target origin each time. Messages coming in are checked against the same value at the top of the `window` `message` listener:

```javascript
window.addEventListener('message', (event) => {
  if (event.origin !== ZOOM_ORIGIN) return;
  const payload = event.data;
  if (!payload?.type) return;
  // dispatch on payload.type follows
});
```

The first check returns early for any message whose `event.origin` is not the Zoom origin. The second discards any payload that has no `type` field. Only messages that pass both checks reach the code that dispatches on `payload.type`.

Initialization order is addressed in the example's operational notes, which advise calling the Smart Embed APIs only after the iframe readiness callback has fired.